A program manager, Dmitri, looks after the fields his team fills in on its product records and the choices offered in them. He wants to learn whether Claude can see which fields exist, work with their options, and list the team's portals.

His team works in Productboard, and the Productboard connector in the Claude marketplace lists four field and portal tools. Three concern fields: `entities_list_entity_field_names`, `entities_list_field_options` and `entities_manage_field_options`. The fourth, `entities_list_portals`, concerns portals.

Reading the names against his questions, there is one tool for listing field names, one for listing field options, one for managing field options, and one for listing portals. All four carry the `entities_` prefix, which 11 of the connector's 24 tools share. Dmitri needs a Productboard workspace admin to turn on MCP access before the connector can be used.